Every call to Claude Platform's Usage and Cost Analytics API (beta) must include `starting_at`, and the value has two lower bounds: it must fall on or after 2026-01-01 and within the last 456 days. Earlier history lives in the Admin API's legacy reports, `GET /v1/organizations/usage_report/messages` and `GET /v1/organizations/cost_report`, which have no date floor. Claude Console organizations have both of them. Claude Models on Google Cloud (Anthropic managed) has only the usage report, and Claude Platform on AWS has neither.